**I'm passing `organization_id` on plugin reads and getting `404` for some organizations and `400` for one. How do I tell these apart?**

On the Claude Enterprise Plugins API, an `organization_id` value that is neither a UUID nor an `org_` ID returns `400`, so check that value's format first.

A `404` for the named organization has these possible causes:

- The organization is not under the key's parent organization.
- The Plugins API is not available to that organization.
- The key can't read linked organizations and named one other than its own. `read:plugins` keys, for example, read only the organization they were created in.

The Compliance API being off can produce either status too. A key with no organization of its own then gets `404` on every request. Other keys get `400` if they have `read:compliance_org_data` without `read:plugins` or `read:org_audit`.